After locking permission rules to the company's central policy, an administrator named Wei ticks "approved external tool servers only" off his rollout list. A week later he finds that the central list of permitted servers isn't the only one in effect.

He set the wrong key for that job. In Claude Code, `allowManagedPermissionRulesOnly` limits which allow, ask and deny rules from developers' settings apply. It doesn't lock down the MCP server allowlist, which is the list of MCP servers that users can add. A separate key handles that: `allowManagedMcpServersOnly`, which makes the managed MCP allowlist the only one that applies. Both keys have Managed scope, so both go in the settings that the organization deploys. To control permission rules and the MCP allowlist together, Wei needs to set each of them.